# How to register a private Kubernetes cluster as a federation issuer for the Claude API

Workload Identity Federation lets a workload trade a JWT signed by your OIDC identity provider for a short-lived Anthropic access token. These steps cover a Kubernetes cluster that the public internet cannot reach.

**1. Create an issuer for this environment.** A federation issuer (`fdis_...`) registers an OIDC provider with your Anthropic organization in the Claude Console. The usual pattern is one issuer for each environment, so production and staging clusters are registered separately.

**2. Enter the issuer URL.** Copy the `iss` claim from one of the cluster's JWTs exactly as it appears.

**3. Set the JWKS source to `inline`.** The JWKS source tells Anthropic where to get the public keys that verify JWT signatures. The default, `discovery`, depends on the provider serving `/.well-known/openid-configuration` at the issuer URL, and `explicit_url` points at a JWKS endpoint directly. Any URL that Anthropic fetches must use `https`, port 443, and a public DNS hostname that resolves to public IP addresses, and IP literals are refused. With `inline`, you upload the key set yourself.

**4. Keep the internal hostname.** The URL restrictions cover only what Anthropic fetches. In `inline` mode, as in `explicit_url` mode, `issuer_url` is compared as a string, so an internal hostname is acceptable there.

**5. Add federation rules.** A federation rule (`fdrl_...`) maps matching JWTs from the issuer to a service account, the non-human identity that the token acts as. One issuer can carry many rules, for instance one per team, namespace, or permission level. To admit a single workload, give `subject_prefix` its full subject, such as `system:serviceaccount:prod:worker`, which is matched exactly. To admit every subject that begins with a given string, end the value with `*`, as in `system:serviceaccount:prod:*`.